"All three of our account IDs start with the same digits, so I matched those and added a star," reads a pull request for a bicycle-repair booking assistant on Cloud Run. The author wanted one shortcut that admits every worker that calls the Claude API.

The reviewer should reject it. The change edits a federation rule in Workload Identity Federation (WIF), the setting that decides which Google-signed identity tokens can be exchanged for Claude API access tokens. A Google token's `sub` claim is an opaque numeric ID without a stable prefix. A `subject_prefix` ending in `*` consequently matches arbitrary service accounts in every Google Cloud project, including projects the team doesn't own, and any of those accounts could obtain a federated Anthropic token.

The fix is to drop `subject_prefix`, put the full numeric ID in `claims.sub`, and pin `claims.email` and `audience` as well.